**Q: I assumed a 404 on the workspace header meant someone deleted the workspace, but I can see it in the Claude Console. What else could it be?**

A: A 404 `not_found_error` here means that the workspace named in `anthropic-workspace-id` is outside your API key's reach. A workspace that doesn't exist is just one example. The key may work only in a different workspace. If the key is scoped to the organization, its owner, meaning the person or service account it acts as, may lack access to that workspace.

The message reads ``Workspace `<uuid>` not found.`` and identifies the workspace by its UUID, not by the `wrkspc_` ID that you sent, so the two values won't match. Check the key's scope first, then its owner's workspace access.